The Admin API supports three operations for Claude project tags, the cost-code labels available on Enterprise plans: listing tags, adding values to a tag's list, and setting a project's tags. It can't create tags, archive values, or create projects. Calls need a key with the `read:project_tags` and `write:project_tags` scopes, which the Primary Owner creates in Organization settings > Organization > API. The API is in beta, so paths and names may change.